**Q: Scheduled task gets deleted, its sessions go with it. Does the Activity Feed log those session removals?**

It doesn't. When a user deletes a scheduled task, the sessions that its runs started are deleted, and the Compliance API's Activity Feed has no record of those session deletions. The feed also omits the deletion of the task itself.

For a Claude Enterprise organization, this means the feed can't tell you that sessions disappeared because a task was removed. The remote session endpoints, which return cloud sessions such as Cowork scheduled task runs, no longer return the deleted sessions, and their transcripts cannot be recovered through the Compliance API.